A sports-league app cut off a misbehaving fixtures agent from its stadium-booking tool, then had to undo a server upgrade using a backup taken before that cleanup. The team needs to know what must be redone.

For self-hosted Claude Managed Agents rolling back to a release with workload authorization grants (WAG, in beta, which give each agent its own OAuth access token), two jobs follow a restore. The team repeats each deletion made after the backup, and it stops an agent's access again if it had been stopped.

Stopping access takes four steps. Remove the MCP server's entries and toolsets from the agent and from each subagent that any of its versions lists. Have the authorization server refuse them and revoke their tokens. Restart the servers. Revoke any other vault credential for that MCP server where it was issued. The agent's `wag` credential and its vault stay in place.